Enterprise Frontier Safeguards (EFS) for customer traffic, in beta, doesn't pass down to a customer's customers. EFS sends Claude safety data to a bucket held by the company offering it or by that company's customer. If a customer in turn serves Claude to customers of its own, those downstream customers can't get EFS through the original company.